To tell in which direction an organization's Claude Code managed-settings serving mode moved, compare the before and after values on the Claude Compliance API record. The mode in force just before the switch is in `previous_mode`, and the mode in force just after it is in `current_mode`. Both accept `"org_level"`, `"group_based"` and `"unspecified"`. The activity that carries them is `org_claude_code_managed_settings_mode_updated`, shown here in part:

```json
{
  "type": "org_claude_code_managed_settings_mode_updated",
  "previous_mode": "org_level",
  "current_mode": "group_based"
}
```